A senior TypeScript reviewer leaves the same comment on pull requests week after week: no enums. Much of the code is written with Claude Code, and her review notes never reach its instructions.

Claude Code's GitHub Action closes that gap. She installs it by running `/install-github-app` in Claude Code. After that, she can tag `@claude` in PR comments to add learnings to `CLAUDE.md`, the team's shared file of rules for Claude, as part of the review:

```
nit: use a string literal, not ts enum  @claude add to CLAUDE.md to never use enums, always prefer literal unions
```

One comment now corrects the pull request's author and records the rule for Claude. This practice is called "Compounding Engineering," because each correction makes every future session better.